Dozens of internal data sources connected to Claude, with thousands more being considered: that was the figure Anthropic gave for Bristol Myers Squibb in the results of its case study "Speeding up new medicine discovery." The pharmaceutical company, whose archive spans research, clinical, manufacturing and commercial data, made these connections through MCP integrations.